`inferenceCredentialHelperTtlSec`, `inferenceCredentialHelperTimeoutSec` and `inferenceCredentialHelperSilentRefreshEnabled` control the timing and refresh of the credential helper script in Claude Desktop on 3P (third-party). The app names the first "Helper script TTL", the second "Credential helper timeout" and the third "Re-run helper for silent refresh". They are managed-configuration keys in the Connection category that also work with the Admin Console. The script itself is configured under a different key, `inferenceCredentialHelper`.